A developer who runs a monthly meetup wants a short, hands-on exercise about splitting an overgrown AI agent into smaller parts, and she would like it to come with working sample code. Anthropic published one from its Code with Claude 2026 event: Workshop W5, "Compose multi-agent systems with Skills and MCP", planned for 45 minutes. Its sample is StockPilot, an inventory-management agent. The files are in the `agent-decomposition/` folder of the GitHub repository anthropics/cwc-workshops:

```bash
git clone https://github.com/anthropics/cwc-workshops && cd cwc-workshops/agent-decomposition
```

She should know one condition before she builds an evening around it. The materials carry the notice "Workshop materials. Not maintained and not accepting contributions." If her group finds a problem in StockPilot, the repository does not take fixes back, and nobody is keeping the code up to date.